**I tab away while Claude Code works and come back to find it's been waiting on me for ages. Can it alert me? Also, could it run my linter automatically?**

Hooks cover both. In Claude Code, a hook is a shell script that fires on an event, such as before a tool runs, after a file edit, or when Claude is waiting on you.

For the first problem, set up a Notification hook that pings your desktop when Claude needs input. It's a common first hook. For the second, the same mechanism can run your linter after every edit. Hooks can also post to Slack or block edits to protected paths.